`signature-playbook.md` is the document that the Zoom plugin for Claude names for "Invalid signature" questions about the Zoom Meeting SDK on Android. The pointer appears in the practical guidance of the plugin's Android reference file, `skills/meeting-sdk/references/android.md`, which hands this topic off to the playbook. The Zoom plugin is published under `partner-built/zoom-plugin` in the anthropics/knowledge-work-plugins GitHub repository.